**Q: I'd like to put a Managed Agents deployment on hold and bring it back later. I see `pause` in the TypeScript SDK, but where is `resume`?**

The counterpart of `pause` is named `unpause`. In the Anthropic TypeScript SDK, both methods sit on `client.beta.deployments`, the beta namespace for Managed Agents deployments, and both take the deployment's ID as the first argument:

```ts
// POST /v1/deployments/{deployment_id}/pause
client.beta.deployments.pause(deploymentID, { ...params })

// POST /v1/deployments/{deployment_id}/unpause
client.beta.deployments.unpause(deploymentID, { ...params })
```

Each one is a POST to its own subpath of the deployment, `/pause` or `/unpause`. The return type is the same for both calls: `BetaManagedAgentsDeployment`, the deployment object.